**Briefing: what the `virtual-agent/android` skill is and how it is declared**

The Zoom plugin in Anthropic's knowledge-work-plugins GitHub repository is a partner-built Claude plugin that helps plan, build and debug Zoom integrations. Its Android skill for Zoom Virtual Agent lives at `partner-built/zoom-plugin/skills/virtual-agent/android/SKILL.md`, and the file opens with this frontmatter:

```yaml
---
name: virtual-agent/android
description: "Zoom Virtual Agent Android integration via WebView. Use for Java/Kotlin bridge callbacks, native URL handling, support_handoff relay, and lifecycle-safe embedding."
user-invocable: false
triggers:
  - "virtual agent android"
  - "android webview zva"
  - "zoomCampaignSdk:ready android"
  - "support_handoff android"
  - "javascriptinterface"
---
```

**Scope.** As the description says, the skill concerns Zoom Virtual Agent running in a WebView on Android. Its intended uses are bridge callbacks written in Java or Kotlin, handling of URLs on the native side, relaying `support_handoff`, and embedding that is safe across the lifecycle.

**Invocation.** The `user-invocable` field is set to `false`. Five trigger phrases are declared instead of a single keyword: a plain product phrase ("virtual agent android"), a WebView phrase ("android webview zva"), two phrases built on identifiers ("zoomCampaignSdk:ready android" and "support_handoff android"), and "javascriptinterface", the only one without the word "android".

**Neighbouring skills.** A chaining list at the end of the file names two other skills in the plugin. Product-level patterns are in the parent virtual-agent skill, referenced as `../SKILL.md`. Contact Center mobile scope is handled by the `contact-center/android` skill, referenced as `../../contact-center/android/SKILL.md`.